**Bringing a CI job under organization policy**

Tariq maintains build pipelines at a robotics company. He has been copying the admin's Claude Code rules into a CI script by hand, because the job's Claude Console API key doesn't receive what is set in claude.ai.

To get the Team or Enterprise organization's server-managed settings into that job, he can use an OAuth token:

1. Run `claude setup-token`.
2. Authorize the token for the Team or Enterprise organization.
3. Set it as `CLAUDE_CODE_OAUTH_TOKEN` in the job's environment.
4. Remove any credential that takes precedence over the token, such as `ANTHROPIC_API_KEY`.

This route fails for jobs run with `--bare`, since bare mode doesn't read `CLAUDE_CODE_OAUTH_TOKEN`. The alternative is endpoint-managed settings: Tariq deploys a managed settings file to the machine that runs the job.